**Just registered a bucket and `setup_template_version` came back null. Did I forget to send something?**

You didn't; it isn't a request parameter. On an External Storage object in the Claude API (a beta feature, used with `anthropic-beta: efs-2026-10-01`), `setup_template_version` reports the version of Anthropic's setup template whose IAM role names the storage was found to use at activation.

The value is null whenever no version was recorded. Storage that hasn't been activated is one such case, and a bucket you have only just registered with `POST /v1/organizations/external_storage` is still `pending_configuration`, so null is what you should expect. Storage that isn't on Amazon S3, such as a Google Cloud Storage bucket, is another case with no recorded version.